Years of modal editors have trained Fenna's fingers. In the terminal, she wants her Claude Code extension's results pane to scroll with letter keys, while leaving every other key alone.

The `ui.key` event, added in Claude Code 2.1.333 (November 30, 2026), gives mods that control. A mod is plugin code that hooks Claude Code's events. In the terminal, a hook that names `ui.key` handles a key pressed at the prompt, in a pane or above the prompt. The hook has three choices: pass the key on, take it, or swap it for an editing or moving action.

Fenna writes a hook that names `ui.key` explicitly, swaps her chosen letters for moving actions when they are pressed in the pane, and passes all other keys on. The event was introduced for the terminal.